Two admins at a ferry-timetable app compare what they saw just before deleting an entry. One prompt warned about losing text, the other said nothing about it, and the second admin took the silence as safety.

On the Security posture page in claude.ai, the confirmation for clearing an attestation (a value saved on a control) usually depends on the earlier refusal message. If the organization cannot see the comment, the confirmation does not mention the comment, although clearing still deletes it irreversibly. If a comment could not be loaded, it adds "Clearing also deletes any comment that couldn't be loaded." For an accepted risk on an automatic or information-only control, that sentence says "reason."

One exception exists: an Accepted risk or Failed attestation on an automatic control, noted as not in effect because the control's check passes, gets a confirmation that does not depend on the message.